An engineer on a warranty-reply drafting product has finished the settings that let his server identify itself to Anthropic's authorization server. He assumes the same settings also let the server call Claude for the appliance retailers that pay their own usage.

Linked billing (beta on Claude Platform) keeps these two proofs apart. Client authentication proves that a request to `auth.claude.com` comes from the app. A federation rule, which belongs to the operator service account that bills linked customers, lets the back end call the Claude API as that account. He still has to create the service account and its rule.

The rule's audience affects how many tokens his identity provider issues. Left blank, it usually differs from the **Expected audience** shown on the app's **Client authentication** tab. In that case the server needs two JWTs, one for each audience.